All tests are green for a wholesale flower auction's bidding agent, which runs on self-hosted Claude Managed Agents. Each call to a partner's MCP server carries two things: a vault credential (a stored secret) in `Authorization`, and a short-lived signed token naming the agent in `Agent-Identity-Token`. The developer wants to tick off one more item, that the stored secret alone gets refused.

His tests can't settle it. The `cma-server check-gateway` command, which sends a receiver valid and invalid agent tokens, includes no vault credential at all. A session of an agent whose MCP server entry has `agent_token_header` sends the credential and the token together. Neither one shows that the receiver rejects a vault credential sent without a token. Ask the owner of the partner's MCP server to confirm that it rejects such requests.